**The `/invoke` prefix in the Google Cloud URL for Create a Memory**

The prefix `/v1/projects/{project}/locations/global/workspaces/{workspace_id}/invoke` opens the URL path when the Claude API's beta Create a Memory endpoint is called on Google Cloud (Anthropic managed). It identifies the Google Cloud project, the location and the workspace. The ordinary Claude API path is appended right after it:

```
/v1/projects/{project}/locations/global/workspaces/{workspace_id}/invoke
/v1/memory_stores/{memory_store_id}/memories
```

These two parts join into a single path on the host `claude.googleapis.com`, so `/v1` appears twice. Anthropic's example request uses `global` as the location.